A small bike-share company opens its new station next week, and Dmitri, who handles its Telegram channel, has to tell subscribers. His rough draft rambles and does not say clearly when the station opens.

The `telegram-channel-announcement` skill suits this job. It is one of the 12 Agent Skills in Telegram Posts Skills - Automations.app, a plugin on the Claude marketplace. The skill either drafts a new post or improves an existing one, so Dmitri can start from his rough text. It handles five kinds of Telegram channel post: an announcement, a product update, an event reminder, a service launch, and a breaking operational notice. The station opening is a service launch. The skill works with dated, verified facts, so the post should rest on the confirmed opening date and on details that the company has checked.